"How people check Claude's work", the Anthropic Education Report from September 2026, kept interview responses separate from other records about the people who gave them. Responses were not linked to a participant's Claude Academy account, to their course progress, or to their Claude.ai conversation data. The analysis also contains no personally identifiable information. The report's authors described protecting participant privacy as paramount when researching how people describe their AI use.